**No more pasting a secret at the top of the file**

Every morning, the author of a podcast show-notes generator pastes an API key into line three of a Python script, then deletes it again before committing. The Anthropic Python SDK, used here for Claude Managed Agents, makes that ritual unnecessary. A client built with no arguments finds credentials in the environment: `ANTHROPIC_API_KEY`, `ANTHROPIC_AUTH_TOKEN`, or a profile from `ant auth login`.

```python
import anthropic

client = anthropic.Anthropic()
```

For local development this is the preferred form, and the key stays out of the code. The author sets one of the two variables, or signs in with `ant auth login`, and runs the script unchanged.

The constructor also accepts a key directly:

```python
client = anthropic.Anthropic(api_key="your-api-key")
```

That second form is meant only for cases where a specific key must be injected, which a personal show-notes script does not require.